**How to take Anthropic SDK tracing from a laptop to an observability platform**

These steps use the Anthropic Python SDK with OpenTelemetry.

**1. Register a provider early.** Spans are created by a tracer provider, which also passes them to your exporter. Because the Anthropic SDK adopts the provider your application registers, your Claude calls are written as usual. Do the registration ahead of the first call you want traced.

**2. Confirm spans on the console.**

```python
from anthropic import Anthropic
from opentelemetry import trace
from opentelemetry.sdk.trace import TracerProvider
from opentelemetry.sdk.trace.export import ConsoleSpanExporter, SimpleSpanProcessor

provider = TracerProvider()
provider.add_span_processor(SimpleSpanProcessor(ConsoleSpanExporter()))
trace.set_tracer_provider(provider)

client = Anthropic()
client.messages.create(
    model="claude-opus-5-6",
    max_tokens=1024,
    messages=[{"role": "user", "content": "Hello, Claude"}],
)
```

Expect exactly one `anthropic.messages.create` span in the output.

**3. Change the exporter.** Put an OTLP exporter aimed at your observability platform where the console exporter was.

**4. Pick a different provider if needed.** The registered provider gets the SDK's spans by default. The `tracer_provider` option selects another. It is spelled `tracerProvider` in TypeScript, Java and PHP, `AddSource("com.anthropic.sdk.csharp*")` in C#, `option.WithTracerProvider()` in Go and `OpenTelemetry::tracer_provider()` in Rust.

**5. Account for tracing you already run.** If HTTP client instrumentation supplies trace context and baggage headers, set `ANTHROPIC_OPEN_TELEMETRY_PROPAGATION=false`. The SDK then omits those headers while its spans continue. Propagation starts out on, and every SDK but C# offers the option. If another library traces the SDK itself, silence that client with `Anthropic(open_telemetry=False)` or set `ANTHROPIC_OPEN_TELEMETRY=false`, since spans are otherwise on.